**Q: How would you prompt a code-review bot on the Claude API so developers aren't waiting through a walkthrough for the verdict?**

Tell it the output shape and, ideally, show an example. With a shape to fill, the model stops narrating its way to the answer, and each token it skips comes off the time to finish. Put what the developer acts on at the top so the early tokens are useful:

```
Verdict: request changes
Blocking issue: unchecked null return in the parser
Notes: two optional naming suggestions
```

A tight shape can also squeeze out content the task needs, such as the explanation of a subtle bug. Validate it on your eval, the scored set of sample reviews, before adopting it.